CI pipelines that run Claude Code should connect straight to the upstream model provider, such as Amazon Bedrock, even where developers go through Anthropic's self-hosted gateway. The reason lies in how that gateway signs people in: it uses a browser SSO step that needs a developer's approval. The gateway with this sign-in flow is Claude apps gateway.